**Q: I'm new to tool use. When Claude "edits" a file with the text editor tool, is Claude itself reaching into my disk?**

No. With the text editor tool in the Claude API, Claude only requests file operations. It knows how to ask for a file to be created, a directory to be read or some text to be replaced, but it does not perform those actions by itself.

Your application does the actual work. You write functions that receive each request and carry it out: one path for creating files, one for reading directories, one for replacing text, and so on. A file on your system changes only when your code changes it in response to Claude's request.